`ant beta:sessions connect --web` issues a single-use address for the Console's session viewer, which Anthropic's `ant` CLI serves locally for a Claude Managed Agents session. The address works one time and must be opened within two minutes. The tab that opened it can be reloaded without trouble. To show the viewer anywhere else, run the command again.